# Questions and answers: who gets a new agent version in Claude Managed Agents?

These answers apply to Claude Managed Agents (beta, header `managed-agents-2026-04-01`, which the SDK sets on `client.beta.agents.*` calls). The running example is an agent with dynamic workflows, meaning it writes a workflow of phases and starts a run whose threads do the pieces of the work.

**I want every workflow agent to follow the rule "cite the invoice number". Where does it go?**
Put it in the agent's system prompt, followed by the instruction "state this to every agent word for word". After the next run, get the workflow the agent wrote and search it for the rule's words to confirm that the rule was handed down.

**Does editing the prompt give me a new agent ID?**
No. Call `agents.update()` on the existing agent. When the update changes the agent, the result is a new version under the ID you already have.

**Which sessions see the rule?**
Sessions created afterwards that pin no version. A session that already exists stays on the version it started with.

**My application names a version when it creates sessions. Is that enough?**
Only if you edit it. The pin in your code has to be moved to the new version, or that code goes on using the old one.

**A second agent lists this one. Does it follow along?**
It does not. An entry in `subagents.predefined_agents` or `workflows.predefined_agents` remains at the version listed there. It moves when you update the listing agent and send the list again, naming either the new version or no version.